A 2023 Stanford study tested what happens to language model accuracy when a key fact is placed at different positions within a long context window, the span of text that a model works from. The researchers found that accuracy was highest when the fact appeared at the very beginning or the very end. When the fact was buried in the middle, accuracy dropped by more than 30%. The finding supports the advice to put important material at the edges of a long prompt for Claude.